**Quick one: what picture formats does the code execution tool accept? I assumed PNG and JPEG only.**

Your list is missing half of them. The Claude API's code execution tool, which lets Claude run code in a sandboxed container, supports four image formats for upload: JPEG, PNG, GIF and WebP. A GIF or a WebP file can go in without conversion, just like a JPEG photo or a PNG chart. If your images are in a format other than those four, convert them to one of the supported types before uploading. Once they are in the container, Claude's code can work on them with pillow, which is among the pre-installed file-processing libraries.